`SessionToolRunner` is the lower-level runner for which the Cloudflare Worker demo in anthropics/claude-quickstarts serves as the library-usage reference. With it, the developer passes in their own tools, and their own code owns the heartbeat and force-stop of the work item, the unit claimed from a self-hosted environment's queue. `EnvironmentWorker` composes all of that automatically, but it pulls in the Node-only `agent-toolset/node` module, which a Cloudflare Workers isolate cannot run.